An engineer calls from an airport to say that his laptop bag is missing. Femi, the admin of the company's Claude organization, wants every login for that engineer ended now, but the engineer still works there and needs to stay in the organization.

The action that fits is **Sign out everywhere**. It ends all of a member's sign-ins to the organization, including the Claude Code sign-ins that Claude Desktop makes on remote machines for SSH sessions. That matters here, because the engineer runs Claude Code on two build servers from Desktop.

Femi goes to claude.ai, opens **Organization settings > Members**, opens the menu in the engineer's row, and selects **Sign out everywhere**. The engineer stays a member, so this action differs from removal, which is the one for offboarding someone.